A build engineer runs Claude Code in a pipeline with `claude -p`. The job finishes successfully, yet a setting he added last week seems to do nothing, and no prompt ever told him why.

A `-p` run displays no dialog for broken settings. Claude Code skips a broken user, project or local settings file, or just its broken values, and proceeds with whatever remains. The exception is a managed (organization-deployed) settings document that can't be parsed.

The evidence is on stderr. With the default `text` output format, stderr lists what didn't load or was skipped, in lines like this:

```text
  /home/you/.claude/settings.json (cleanupPeriodDays): Expected number, but received string
```

He should capture stderr in the pipeline log. After a run that ignored a setting, `claude doctor` in the terminal also shows what Claude Code dropped.